**Starting the clock at the first send**

Your app knows when it sent a refresh request but not when `auth.claude.com` replaced the refresh token. That gap shapes the retry rule in Linked billing, part of the Claude Platform OAuth beta. The server must receive a repeat within 30 seconds of the replacement, so measure from the first request's departure and leave room for the second to arrive. The single immediate repeat is for refreshes that may have succeeded: a connection lost after sending, or a `5xx` that isn't a `503` refusal (one marked by `retry-after` and `"type": "error"`).